Omar gave Claude an extra tool server in his old workflow and needs it to survive the upgrade. In Claude Code Action v0.x he described that MCP server as a JSON block in the `mcp_config` input. Version 1.0 deprecates the input and passes the configuration through `claude_args`, which carries Claude Code CLI arguments, with the `--mcp-config` flag. One form is inline JSON in single quotes:

```yaml
- uses: anthropics/claude-code-action@v1
  with:
    claude_args: |
      --mcp-config '{"mcpServers": {"custom-server": {"command": "npx", "args": ["-y", "@example/server"]}}}'
```

The flag also accepts a path, so the configuration can come from a file:

```yaml
- uses: anthropics/claude-code-action@v1
  with:
    claude_args: |
      --mcp-config /path/to/mcp-config.json
```

In the inline form, the `mcpServers` object with its `command` and `args` is the same JSON that `mcp_config` held.